To give a Claude Managed Agent its toolset in PHP, with one default configuration plus adjustments for particular tools, place a single toolset entry in the `tools` argument of `$client->beta->agents->create()`. The default is passed as `defaultConfig`, and the per-tool settings are listed in `configs`. That entry is built by `BetaManagedAgentsAgentToolset20260401Params::with()`, imported from `Anthropic\Beta\Agents`, the namespace that also holds the config and policy classes. PHP SDK versions before 1.0.0 require a `type:` argument on most `::with()` calls.

```php
use Anthropic\Beta\Agents\BetaManagedAgentsAgentToolset20260401Params;

$toolset = BetaManagedAgentsAgentToolset20260401Params::with(
    defaultConfig: $defaultConfig, // toolset default
    configs: $perToolConfigs,      // array of per-tool settings
);
```